For running a deployment right away, the Claude API's beta Deployments API offers an action path that ends in `/run`. The client puts the target deployment's ID into the `{deployment_id}` segment and sends the request with POST. This endpoint carries the title "Run Deployment Now".

```http
# Run Deployment Now
POST /v1/deployments/{deployment_id}/run
```